Getting a file's bytes out of the Claude Files API in TypeScript requires two awaits. The first produces a response object, which is not yet the content, and the second reads the content from that object through `arrayBuffer()`. The call behind the first await is `client.files.download`, found in Anthropic's TypeScript SDK and usable without a beta header from 0.119.0.

```typescript
const response = await client.files.download(fileId); // response object
const data = await response.arrayBuffer(); // file content
```